**Q: Does Claude Code run the telemetry headers script just once at startup? Our tokens expire faster than a typical session lasts.**

It runs repeatedly. Claude Code reruns the `otelHeadersHelper` script, the script that generates headers for OpenTelemetry export, every 29 minutes by default so that tokens are refreshed. If your tokens expire sooner than that, change the interval with the `CLAUDE_CODE_OTEL_HEADERS_HELPER_DEBOUNCE_MS` environment variable.

The refresh helps only when you export over `http/protobuf` or `http/json`, since `grpc` uses just the static headers variables such as `OTEL_EXPORTER_OTLP_HEADERS`. If the helper fails or prints invalid output, the backend receives nothing from the session until the helper works again.